**Where to find a starting point for Claude Code settings**

Anyone configuring Claude Code for a typical deployment doesn't have to begin from an empty settings file. Starter configurations exist for common scenarios, and they're intended to be adapted to your own requirements as a base to build from. Look for them on GitHub under `examples/settings` in anthropics/claude-code; the full address is https://github.com/anthropics/claude-code/tree/main/examples/settings.